The batching nudge, one sentence that gets Claude Fable 5.1 to request independent tool calls together, has a placement that works without any beta. It reads: "First privately list what you need next; then request every item that doesn't depend on another's result in this one response." Put it in a text block within the user message that returns tool results, after the `tool_result` blocks. This replaces the turn-scoped system message (`role: "system"` with `clear_at: "next_user_message"`), which the Claude API offers only with the beta header `mid-conversation-system-clear-at-2026-08-21`.